Priya, a freelance developer, has been hired by a podcast studio that records interviews on Zoom. Before writing code, she wants to know which parts of the plugin she installed apply to fetching recordings and transcripts.

The Recording & Transcription use case in the partner-built Zoom plugin for Claude, found in Anthropic's knowledge-work-plugins repository, lists three skills under "Skills Needed":

- `zoom-webhooks` receives `recording.completed` events, in pipeline mode.
- `zoom-rest-api` downloads recordings and transcripts, also in pipeline mode.
- `zoom-mcp` handles AI-driven transcript and summary retrieval, in agent mode.

Pipeline mode is the webhook-and-API route that saves files after a meeting, while agent mode lets an AI agent search for and retrieve content. For a studio that wants each interview downloaded once it is ready, Priya needs the first two skills; she would add `zoom-mcp` if an agent should look up transcripts.